Before a monthly meeting, Hassan, who coordinates volunteers for a food bank, is asked three questions about the group's text reminders: how reliably they arrive, how many have gone out lately and how many people are on the list.

The food bank sends its reminders through Sent, a service for SMS, WhatsApp and RCS messages, and the Sent connector for Claude covers all three questions with its analytics. It shows the deliverability rate, message volume over time and total contacts. The connector's dashboard tools are `dashboard.deliverability`, `dashboard.messages_sent` and `dashboard.contacts`. Hassan can ask Claude for these figures in one request and bring them to the meeting.